An intern on a research desk faces an empty spreadsheet and a request to compare three large technology companies. He needs a layout to begin with.

The comps-analysis skill in Anthropic's financial-services GitHub repository offers a "Simple Version" example template marked "Start here", filled with sample figures for Microsoft, Alphabet and Amazon. A title block names the companies, the as-of date and the units ("As of Q4 2024 | All figures in USD Millions").

An Operating Metrics block follows, with LTM (last twelve months) revenue, year-over-year growth, gross margin, LTM EBITDA and EBITDA margin. A Valuation Multiples block then shows market cap, enterprise value (EV), EV/Revenue, EV/EBITDA and P/E. Each block ends with a blank row and then Median, 75th percentile and 25th percentile rows.

The skill says its example files are for understanding structure and rigor, not for exact reproduction of format or metrics.